**Cap of one tool per turn, but using a tool stays optional. Possible?**

Claude API. Some user messages need a lookup and others are just "thanks". I want no more than one call either way.

**Answer:** Yes. Leave the `tool_choice` type at `auto`, which is the default, and add `disable_parallel_tool_use: true` inside that object:

```json
{"type": "auto", "disable_parallel_tool_use": true}
```

Each response then contains either zero tool calls or one. Claude won't return two or more `tool_use` blocks (the blocks that request a tool call) in one response, and it can still answer "thanks" in plain text without calling any tool. Your code should handle both outcomes: a response with one call and a response that is text only.